**Two meanings of `--workspace-id` in `ant`**

`--workspace-id` plays one role as a global flag of the `ant` CLI and another on Admin API commands. Globally, it takes a workspace ID of the form `wrkspc_...` and sends it to the Claude API in the `anthropic-workspace-id` header, which is meant for API keys scoped to the organization. Setting the `ANTHROPIC_WORKSPACE_ID` environment variable has the same effect.

```bash
ant models list --workspace-id wrkspc_...
```

Admin API commands define a `--workspace-id` of their own, and there the value identifies the workspace that the command manages.